Daniel has an authorization code and his app's client credentials, and he wants his Zoom bot to join as a signed-in user. He is unsure which request comes first.

The goal is a ZAK token (Zoom Access Key), which proves the bot is authenticated as a specific Zoom user. Per the bot authentication reference in the Zoom plugin from Anthropic's knowledge-work-plugins repository, step 1 is obtaining an OAuth access token, because the ZAK request is authorized with it:

```bash
curl -X POST "https://zoom.us/oauth/token" \
  -H "Authorization: Basic {BASE64(client_id:client_secret)}" \
  -d "grant_type=authorization_code&code={auth_code}&redirect_uri={redirect_uri}"
```

The `Authorization` header uses Basic authentication with `client_id:client_secret` encoded in Base64. The body carries `grant_type=authorization_code`, his code and the redirect URI. Daniel then sends the resulting access token as a Bearer token in step 2, the request that generates the ZAK.